Curious about the throwaway files that Claude produces while analysing survey data, Wen wants a script that lists them during a Claude Code session. So far she has been hunting through `/tmp` by hand and guessing which folder belongs to which session.

A hook removes the guessing. Hooks are commands that Claude Code runs automatically at lifecycle events, passing JSON on stdin. From Claude Code v2.1.257, that JSON includes `scratchpad_dir`, the path to the session's scratchpad directory, where Claude keeps temporary working files. A value has a form like `"/tmp/claude-1000/.../scratchpad"`.

The field is absent when the session has no scratchpad or when the temp directory is unavailable, so Wen's Python hook checks first:

```python
import json, os, sys

pad = json.load(sys.stdin).get("scratchpad_dir")
if pad and os.path.isdir(pad):
    with open("/tmp/scratch-list.log", "a") as log:
        print(os.listdir(pad), file=log)
```